**Fallback configuration reaches only the requests sent with it**

Fallback for Claude API refusals doesn't automatically extend to everything an application sends. Three senders are worth inspecting when a refusal slips through: a retry handler, a background worker, and a subagent, any of which can issue a request without fallback. The client-side fallback middleware has a boundary of its own, because it handles only calls to the beta Messages methods. Among the five likely causes of a refusal that returns with fallback set up, a skipped fallback ranks last.